Every month, IT manager Wen cross-checks the HR leavers list against each software subscription by hand. Claude is the newest item, and finance wants to know who actually uses it and what it costs.

CloudEagle.ai integrates with the Claude Compliance API to give IT and security teams first-party visibility into who uses Claude and whether their access is current. It pairs activity data with usage and spend analytics and with automated provisioning and deprovisioning, meaning the granting and removal of accounts. Claude is then governed alongside every other SaaS and AI tool.

The Compliance API is available to Claude Enterprise plans and Claude Platform customers. On Claude Enterprise, only the Primary Owner can enable it. Wen, an Owner, can then click "+Create key" under Keys for a key limited to her own organization and continue with the CloudEagle.ai setup guide.